**Q: What is the first thing Anthropic's AI-native SDLC playbook tells a team to do in the planning stage?**

A: Capture the idea as a file. In the playbook on the software development lifecycle (SDLC), written by Louis Claxton and dated August 21, 2026, the play for Stage 1: Plan is called "Capture as intent.md". A play is one of the playbook's modular practices. The intent is captured once, in the words of the person who originated it, and saved as intent.md, a markdown proto-spec kept in version control. That file states what is wanted, why it is wanted, and under which constraints. It is human readable, and the next stage can consume it immediately.